How quickly value reaches customers, and not only how fast AI writes code, is the measure of success at Rakuten, where speed and ROI (return on investment) are named as the key metrics. The stated aim is to multiply what each team can achieve, beyond automating existing tasks. These views come from Yusuke Kaji, Rakuten's General Manager of AI for Business, speaking in Anthropic's case study about Claude Code at Rakuten.